**Q: I've never done taxes with an AI before, so bear with me. My understanding of Aiwyn Tax is that I hand Claude my W-2 and end up with an actual 1040 file. Is that really how it goes?**

Yes, that matches how the Claude marketplace listing for Aiwyn Tax (formerly Column Tax) describes it: "Give Claude your tax documents (e.g. W-2s) and get a 1040 PDF back." Your tax documents are the input, and W-2s are named as an example of what you might supply. The output is a 1040 in PDF format. The plugin's stated purpose is to estimate your federal and state taxes using Aiwyn's tax engine.